Security posture results read through the Compliance API can add up to different numbers than the Security posture page displays. Some controls that the page counts are absent from the response, so the passed number and the total can both come out lower. An automatic control whose check fails while a Completed attestation is in effect is rated `failed` in the response but shown as Passed on the page. Timing matters too: every request and every page load evaluates all controls afresh, so a setting can change between the two, or be unreadable for only one of them.